**Full tool list for the Salesloft integration in Claude?**

The Salesloft listing on the Claude marketplace shows 14 tools, the named operations the integration provides for reaching live Salesloft data:

```
account_by_id
conversation_by_id
conversation_recording_by_id
conversation_transcript_by_id
current_team
current_user
opportunity_by_id
person_by_id
search_accounts
search_conversations
search_opportunities
search_people
search_users
user_by_id
```

By name they fall into three groups. Seven end in `_by_id`, five begin with `search_`, and two begin with `current_`, namely `current_team` and `current_user`. Accounts, conversations, opportunities, people and users each have both a search tool and a by-ID tool.